A long answer hits `max_tokens`, and the app sends a request to resume it. No second model will step in on that request if it is refused, and the same holds when the earlier stop came from the server timeout. These resuming requests belong to Resumable Messages on the Claude Messages API, and they are an exception to server-side fallback, the beta feature that reruns refusals on another model.